Pushing a commit starts a new Claude review on GitHub in two situations: the pull request was subscribed with an `@claude review always` comment, or the repository's Code Review setting is **After every push**. Even then, the managed service may keep its earlier result when the lines the pull request adds and removes are unchanged. Opening a pull request, reopening it, or marking a draft ready for review triggers a review in repositories set to either **After every push** or **Once after PR creation**.